**Automatic caching, adaptive thinking and speed mode in PHP**

Automatic caching, set through top-level cache control, reached PHP users of Anthropic's SDK on 2026-02-19. Adaptive thinking and speed mode arrived that day too, along with support for `claude-sonnet-4-6` and Claude Opus 4.6. The SDK also started warning when thinking was enabled for certain models and adopted a `$_ENV`-aware getenv helper. Every one of these changes shipped in Anthropic PHP SDK 0.6.0.